**How to give Claude Code a theme in the Claude desktop app**

Theming the Code tab is done with a mod, the same kind of customization that could already alter what Claude Code does and that can now alter how the tab looks. Anthropic's changelog describes a starting point that consists of asking Claude to make the mod.

1. Open the Claude desktop app and go to the Code tab, which is where theming is available.
2. If you want different colors, confirm your Claude Code version. Color changes need 2.1.324 or later.
3. Work in a local Code tab session, since that is the kind of session Anthropic's instructions name for this request.
4. Decide what the mod should change. The options are the Code tab's colors, the choice of light or dark mode, and a backdrop behind your conversation, which can be animated.
5. Ask Claude to make the mod and describe the look you want.

Anthropic's example request pairs one color with each mode: cream in light mode and dark brown in dark mode. Written out as a message to Claude, it could read: "Make a mod that colors the Code tab cream in light mode and dark brown in dark mode." Because this example sets colors, the 2.1.324 minimum from step 2 applies to it.